Three steps separate the organizations leading in AI from those lagging behind, according to Anthropic, which drew them from its work with organizations seeing measurable ROI (return on investment). Anthropic set the steps out in a guide written for the retail sector. That guide is the Enterprise AI Transformation Guide for Retail, and the claude.com article that announced it is titled "How leading retailers are turning AI pilots into enterprise-wide transformation".